**`test-fixtures/corpus/threads/INC-2013.md` in oncall-kit**

`test-fixtures/corpus/threads/INC-2013.md` is a file in Anthropic's oncall-kit GitHub repository, a reference kit for putting Claude in a team's incident channel. The file's heading labels it "FICTIONAL — test fixture", and it holds a made-up incident thread. An alert fires, and an engineer picks it up and discards a first guess. The engineer then looks at a metrics panel and logs and checks whether a recent deploy touched the affected component. The thread goes on to state a root cause and a fix, and it closes with the incident resolved after metrics are back to baseline.